A job for a newsletter-publishing tool is supposed to authenticate to Claude with its own workload identity, yet the build runner still exports an old API key, and the job keeps using it.

Both `ANTHROPIC_API_KEY` and `ANTHROPIC_AUTH_TOKEN` take precedence over Workload Identity Federation, so they must be unset. To aim the Anthropic SDK at an `org:admin` federation rule, set:

```bash
export ANTHROPIC_FEDERATION_RULE_ID=fdrl_...
export ANTHROPIC_ORGANIZATION_ID=00000000-0000-0000-0000-000000000000
export ANTHROPIC_SERVICE_ACCOUNT_ID=svac_...
export ANTHROPIC_IDENTITY_TOKEN_FILE=/path/to/jwt
unset ANTHROPIC_API_KEY ANTHROPIC_AUTH_TOKEN
```

The service account ID is that of the rule's target. `ANTHROPIC_IDENTITY_TOKEN` can replace the file variable. Add `ANTHROPIC_WORKSPACE_ID` only if the rule is enabled for all workspaces or for more than one; the `org:admin` endpoints ignore the binding. The client is then constructed with no arguments, here in Python:

```python
client = anthropic.Anthropic()
service_accounts = client.organization.service_accounts.list()
```